**The create request that follows a fallback response**

A new create request (`"thread": {"type": "create"}`) is the next step once a fallback model has written a response on a Claude API message thread (beta). It carries the whole conversation, with the fallback model's response and your next message included, and it retains the `server-side-fallback-2026-07-01` beta header. Examine what comes back as you did before: `stop_reason` first, then `usage.iterations`. Once a response has no `fallback_message` entry, its `id` is the one from which to continue the new thread.